**Saving the transcript before it is summarized**

Compaction in the Claude Agent SDK replaces older messages with a summary, so an application that wants the complete transcript should archive it first. The hook that runs at that point is `PreCompact`, and its `trigger` field reports `manual` or `auto`. An application also does not have to wait for automatic compaction. It can request compaction whenever it likes by passing the prompt string `/compact`, which needs no special handling because commands sent that way are regular SDK inputs.